Access Transparency was enabled this morning for a company that makes recipe-planning software on Claude Platform. A developer immediately points her new verification script at the Compliance API, asks for the latest signed checkpoint, and gets `404`. She tries the endpoint for verifier keys and sees `404` there too, and starts hunting for a typo.

That response can be the expected one. The Access Transparency transparency log, a beta append-only record of Access Transparency events, does not come into being at enablement. An organization's log is created when its first Access Transparency event is recorded after enablement. Before that moment, all transparency log endpoints answer `404`. Her script should allow for this state on a newly enabled organization that has no recorded events yet, and try again on its next scheduled run instead of failing as though the URL were wrong.